The Claude API can be used at FedRAMP High in two ways: through Amazon Bedrock in AWS GovCloud, or through Google Vertex with Assured Workloads. FedRAMP is a certification for cloud services. Anthropic states that the Claude API from Anthropic itself, including Claude Platform on AWS, is not FedRAMP authorized today, and it advises using Bedrock or Vertex when a FedRAMP environment is needed.